# Decision Guide: One Agent or Several?

This guide follows Anthropic's article "Building multi-agent systems: When and how to use them" (January 23, 2026). A single-agent system runs one LLM in one context window with all the tools. A multi-agent system divides the work among several agents with separate contexts, which adds capacity but costs more tokens and coordination.

**What is the default?** Anthropic's closing advice is to begin with the simplest approach that works and to add complexity only when evidence supports it.

**Is there a real constraint?** This is the first check the article sets before adopting multiple agents. Look for a genuine limit that a multi-agent design would solve:

- The task runs into context limits.
- Parts of the task could run in parallel.
- The work needs specialization.

If no genuine constraint can be named, the first check has not been met.

**How would the work be divided?** The second check is that decomposition follows context, not problem type. Group work by the context it requires, not by the kind of work it is.

- Boundaries the article calls effective include independent research paths, such as "market trends in Asia" versus "market trends in Europe," and separate components with clean interfaces, such as frontend and backend work under a well-defined API contract.
- Boundaries it calls problematic include sequential phases of the same work, tightly coupled components, and work requiring shared state.

A proposed design that gives planning, implementation, and testing of one feature to different agents fails the second check, because those phases share too much context. An agent handling a feature should also handle its tests, since it already has the necessary context.